# Worked Example: An Approval Gate with MCP Tasks

A release tool on a Model Context Protocol (MCP) server builds an application and then needs a person to confirm before it publishes. Approval gates, review steps and other operations that pause for user confirmation are a good fit for MCP Tasks, the extension in which a server returns a task handle that the client polls. One run looks like this.

1. The client sends `tools/call` with the Tasks capability declared. The server responds with a `CreateTaskResult` containing a `taskId` and the status `working`.
2. While the build runs, the client calls `tasks/get` with that `taskId` and keeps seeing `working`.
3. The build finishes and the server needs approval, so the task moves to `input_required`. The next `tasks/get` response includes an `inputRequests` map, which here holds an elicitation, a request for the user's confirmation. The map can hold other server requests as well.
4. The client presents the request, and the user approves.
5. The client sends `tasks/update` with the `taskId` and the answer in `inputResponses`. The server acknowledges it.
6. Polling resumes, and the status is `working` again while the server publishes.
7. A final `tasks/get` returns `completed`. The `result` field contains what the original `tools/call` would have returned synchronously.

The client started every exchange in this run. The approval request reached it inside a polling response, so no second connection and no unsolicited server-to-client message was required.

Had a JSON-RPC error occurred during publishing, step 7 would have shown the status `failed`, with that error in the `error` field. Both `completed` and `failed` are terminal, so the client stops polling in either case.